An engineer is leaving a bike-share analytics team on Friday. Her manager must work out which Claude keys act as her personally and which belong to automated jobs, and guessing from creation dates has not helped.

Each API key returned by Anthropic's Admin API has a `principal` field, the identity that the key acts as. It takes one of three forms:

- Personal key: `{"type": "user_actor", "user_id": "user_..."}`
- Service account key: `{"type": "service_account_actor", "service_account_id": "svac_..."}`
- Workspace key: `null`

A service account is a non-human identity with an ID starting `svac_`. The manager lists keys with `client.organization.api_keys.list` in the Python SDK and picks out those whose `principal` type is `user_actor` and whose `user_id` matches the departing engineer. A `null` value is not missing data: it marks a workspace key, and the script should expect it.